# Postmortem: three errors in an internal session dashboard

A team running multiagent sessions on Claude Managed Agents (beta) built a dashboard whose numbers disagreed with the Claude Console. This illustrative review records the causes.

**Error 1: cost shown a hundred times too high.** One session displayed $187. Its `usage.list_cost` was `{"amount": "187", "currency": "USD"}`. The `amount` string holds whole cents, so the session's cumulative consumption at public list rates came to $1.87. The fix, in Python on the session's parsed JSON:

```python
cents = int(session["usage"]["list_cost"]["amount"])
print(f"${cents / 100:.2f}")
```

**Error 2: inflated billable time.** The dashboard read `active_seconds` from the session's `stats` object, which adds together every thread's own active time. Two threads running side by side for the same 60 seconds contribute 120 seconds there. Runtime cost is priced on `usage.active_seconds` instead, which measures time during which at least one thread was running and would count those 60 seconds once.

**Error 3: incomplete totals.** The collector fetched sessions in the middle of their work. The `usage` field accumulates token counts, server tool use, active time, and tracked list cost, and the latest totals come from fetching the session after it goes idle. The collector now waits for that.

**How the fixes were checked.** A Developer opened the session viewer (available to Developers and Admins only) and used two tabs of its Inspector side panel. The **Session** tab shows details, metadata, and cumulative cost over time, plus spend against the session's budget when one is set. The **Threads** tab lists each thread's status, context size, and cost, and selecting a thread shows details such as its agent, model, and context usage.